An accounts-payable bot clicks through an old desktop invoicing program on behalf of a bookkeeping firm. After the developer changed the model to Claude Fable 5.2 on the Claude API, every request came back with a 400, although nothing else in the code had changed.

The cause is the version of the computer use tool, the Claude Platform feature for having a model operate a computer. The bot still declares the earlier `computer_20251124` tool. On Claude Fable 5.2 (`claude-fable-5-2`), that tool returns a 400 on every platform except Amazon Bedrock. This is one of the model's breaking changes from Claude Fable 5.1.

The fix is to move the bot to `computer_toolset_20260801`. A colleague running Claude Fable 5.2 on Amazon Bedrock would not see this 400, so a passing test there says nothing about the Claude API deployment.